**Losing hooks, permission rules and sandbox settings to one bad value**

One rejected value can take a whole Claude Code settings file out of a `claude -p` run:

```text
/home/you/.claude/settings.json (cleanupPeriodDays): Expected number, but received string
```

That file's hooks, permission rules and sandbox settings are then inactive, although environment variables it set earlier can remain. Where only entries are skipped, everything else in that file still applies. The remedy is to correct every listed problem and restart Claude Code, or to resend settings that came through `applyFlagSettings` (labeled SDK inline settings). With the default `text` output format, stderr lists whole-file failures under "These settings did not load".